A design reviewer is preparing a comparison of part options for a review meeting. One option fails a requirement that every design must meet, yet it does well on mass and cost. His instinct is to give it a poor mark for the failed requirement and let the weighted total sort it out.

The claude-for-manufacturing plugin's variant manifest contract, in anthropics/claude-plugins-official, rules that approach out. It says the `trade-study-report` skill checks constraint compliance, meaning whether an option satisfies the hard requirements, separately from scoring. An option that violates a hard requirement is "disqualified, not low-scoring", and the contract calls mixing the two a common error. The reviewer should treat compliance as its own check, mark the failing option as disqualified, and keep the requirement violation out of the score rather than expressing it as a penalty.